**`Effort 'xhigh' isn't available with thinking turned off on this model`**

Claude Code shows this error when extended thinking is off and the effort level is above `high`. The selected model doesn't accept that pair of settings, so the API rejects the request.

```text
API Error: Effort 'xhigh' isn't available with thinking turned off on this model · run /effort high to continue, or turn thinking back on (unset MAX_THINKING_TOKENS=0)
```

Either drop effort to `high` or below, for example with `/effort high`, or re-enable thinking. To re-enable it, unset `MAX_THINKING_TOKENS` or remove `"alwaysThinkingEnabled": false` from your settings.